Must an agent created with the `ant` CLI also be run with the `ant` CLI? No. A team might keep its agent definitions under `agents/`, let CI sync them with `ant apply` (which requires CLI version 1.30.0 or later), and have application code run those agents through a Claude SDK. A teammate could run the same agents from a terminal with `ant`. In both cases, the thing being started is a Claude Managed Agents session.